**How do I list the files belonging to a Managed Agents session with the SDK?**

*New to Claude Managed Agents and using the Anthropic SDK from TypeScript. I have a `session` object and want to see its files. What does the call look like?*

Call `client.beta.files.list` with the session's ID as `scope_id`, and pass the Managed Agents beta value in `betas`:

```typescript
const files = await client.beta.files.list({
  scope_id: session.id,
  betas: ["managed-agents-2026-04-01"],
});
```

The `betas` line is required. Managed Agents is in beta, and filtering files by `scope_id` needs the `managed-agents-2026-04-01` header. The SDK sets that header automatically on agent, session and similar calls, but `client.beta.files` leaves it off, so this call has to name it explicitly.